# Questions and Answers on Authentication in Anthropic Vault Credentials

**What does the documented example of `anthropic_beta_vault_credential` configure?**
The example for this resource of the Anthropic Terraform provider uses `static_bearer`. It points `vault_id` at an `anthropic_beta_vault` resource, adds `display_name` and `metadata`, and fills the token and URL with placeholder values:

```terraform
vault_id = anthropic_beta_vault.example_beta_vault.id
auth = {
  static_bearer = {
    token_wo         = "bearer_exampletoken"
    token_wo_version = 1
    mcp_server_url   = "https://example-server.modelcontextprotocol.io/sse"
  }
}
display_name = "Example credential"
metadata     = { environment = "production" }
```

**Which settings govern substitution in the `environment_variable` configuration?**
Two nested attributes of `auth.environment_variable` do. `injection_location` says where in the outbound request the secret value may be substituted, and `networking` says on which outbound hosts.

**What do `body` and `header` mean?**
They are the two booleans in `injection_location`. With `body`, the secret is substituted when the placeholder appears in the body of the request. With `header`, substitution happens when the placeholder appears in the value of a request header.

**If `body` is set to `true`, what happens to `header`?**
It defaults to `false`. The reverse also holds: `body` has a default of `false` when `header` is `true`.

**What options does `networking` have?**
It has two optional nested attributes, `limited` and `unrestricted`. The `limited` option contains `allowed_hosts`, the list of destination hosts of the outbound requests that the credential's secret is substituted into.